A catch-all branch such as Python's `case _:` is a common way to finish a handler for `stop_reason`, the Claude Messages API field that explains why generation ended. If that branch regards every unlisted value as a finished answer, a response that failed to match its schema passes through as if it were usable. Applications relying on structured outputs or strict tools close the gap by adding an explicit case for `schema_enforcement_failed`, the value that models later than Claude 5.5 can return for such mismatches.